On one laptop, a newsroom developer's panel shows the details of every job his Python agent adds. On a colleague's older install, the same code raises a `KeyError`.

The panel reads the output of `TaskCreate`, a task-tracking tool in the Claude Agent SDK for Python, where `task.description` is optional. Read that key first, and fall back to the streamed `tool_use` input when it is absent. Here `output` is the tool's output dict and `tool_input` is that input:

```python
task = output["task"]
if "description" in task:
    text = task["description"]
else:
    text = tool_input["description"]
```

The key requires Python Agent SDK 0.2.177 or later, plus Claude Code v2.1.317 or later if you set the `cli_path` option. From Claude Code v2.1.268, `TaskCreate` is available by default only on Claude Opus 4.7, Claude Sonnet 4.6, Claude Haiku 4.5, and earlier models; others require opting in.